# How to make `agent-builder.yml` work in a new deployment

Anthropic's archived `riv2025-long-horizon-coding-agent-demo` runs a coding agent on AWS Bedrock AgentCore, with five GitHub Actions workflow files. Its LEARNINGS.md audits all five for hardcoded values and tags some items **[must fix]**, meaning that the item breaks the workflow for any new deployment. The `agent-builder.yml` workflow, which calls `invoke_agent.py`, has four such items: the top-level `env.AWS_REGION`, the top-level `env.AGENTCORE_AGENT_ID`, and the `--agent-arn` and `--region` flags of that call.

**Step 1: Move the agent ID.** `env.AGENTCORE_AGENT_ID` holds a literal runtime ID. Create a repository variable under `Settings → Variables → Actions` and reference it as `${{ vars.AGENTCORE_AGENT_ID }}`.

**Step 2: Parameterize the top-level region.** Replace `AWS_REGION: us-east-1` with:

```yaml
AWS_REGION: ${{ vars.AWS_REGION }}
```

**Step 3: Supply the account number.** Either add `AWS_ACCOUNT_ID` as a repository variable or look it up while the job runs:

```bash
AWS_ACCOUNT_ID=$(aws sts get-caller-identity --query Account --output text)
```

**Step 4: Rebuild the ARN.** An ARN is the AWS identifier of a resource, here the agent runtime. The original `--agent-arn` flag spells out both the region and the account number, even though the agent ID within it already comes from the env block. Replace it with:

```bash
--agent-arn "arn:aws:bedrock-agentcore:${{ vars.AWS_REGION }}:${AWS_ACCOUNT_ID}:runtime/${{ vars.AGENTCORE_AGENT_ID }}"
```

**Step 5: Change the region flag.** Swap `--region us-east-1` for `--region ${{ vars.AWS_REGION }}`; LEARNINGS.md also accepts `${{ env.AWS_REGION }}` at this point.